ACE, short for Anthropic Consulting and Engineering, is a Caylent practice that delivers its work through forward-deployed teams. These teams embed inside customer organizations. Once there, as Anthropic's Caylent case study describes it, they build the integrations and internal capabilities that make AI adoption stick. Caylent is a cloud consultancy working on Amazon Web Services.